Whether a person's individual interview answers are made public is tied, where applicable, to choices that the person makes during the session. Anthropic may publish and share such answers de-identified and in line with those choices. Aggregated or de-identified summaries of the research may be published and shared as well. These terms apply to Anthropic Interviewer, Anthropic's research survey tool, for any session completed on or after March 23, 2026.